**`instructions` and threshold compaction on a thread**

Supplying `instructions` for compaction at a token threshold gets a 400 error when the request includes `thread`, and so does leaving `pause_after_compaction` at its default of `false`. On the Claude API, Claude Platform on AWS, and Claude in Microsoft Foundry, message threads (beta) allow exactly one form. It omits `instructions`, sets `pause_after_compaction` to `true` explicitly, and uses the `compact_20260112` edit.